Claude Mythos 5.1 appears on just one of the two Amazon Bedrock lists for setting effort through a system message's `output_config`: the Claude in Amazon Bedrock list, which it shares with Claude Opus 5.5 and Fable 5.1. The InvokeModel API list repeats those two and adds Claude Mythos 5.2, Fable 5.2, Sonnet 5.6 and Opus 5.6. InvokeModel requests put `mid-conversation-output-config-2026-07-01` in the body's `anthropic_beta` array. The beta feature involved is per-message `effort`.